Compare a Claude API request before and after a decode and re-encode in Go, and you might find a key gone, a union value gone, or a `null` gone. Each gap has its own cause in the Anthropic Go SDK. The key had no matching definition in the struct. The union variant was unknown, which affects most unions. The `null` sat on a field that is not a `param.Opt[T]`. No error reports any of them, because parameter types (names containing `Param`, like `ToolUnionParam`) are designed for outgoing requests only.